Where do the public keys come from? A developer at a florist-delivery network has downloaded a signed statement about Anthropic's access-event history and is about to email support asking for a key to check it with.

No email is needed. The statement is a checkpoint from Claude Platform's transparency log, a beta part of Access Transparency that is available to eligible customers. The keys are served in-band: the verifier keys endpoint, read through the Compliance API like the rest of the log, returns the public keys that sign checkpoints.

The developer fetches the keys, verifies the checkpoint's signature, and confirms that the signing key appears in Anthropic's published key fingerprints. A signature by a key on that list proves the checkpoint came from Anthropic's log. Showing that earlier history only grew is a separate step, which takes a consistency proof from a previously saved checkpoint.